**Q: Core Maintainers are the top authority in MCP, right?**

One level sits above them. SEP-932, the governance proposal for the Model Context Protocol (MCP) project created on 2025-07-08, placed Lead Maintainers at the top of its four-level hierarchy and gave them three powers. Lead Maintainers can veto any decision. They appoint and remove Core Maintainers, the group responsible for protocol evolution and project direction. They also hold admin access to all infrastructure.

The two vetoes differ in reach: Core Maintainers can veto Maintainer decisions by majority vote, while the Lead Maintainer veto covers any decision. SEP-932 is a Specification Enhancement Proposal with Final status, preserved as a historical record that does not reflect later changes.